"Zero repositories removed," reports a bot at a 3D-printing service, right after an admin withdrew Claude's blanket access to an entire GitHub organization in its Slack setup. The bot counts list entries and found none.

A blanket grant is an `owner/*` entry in a Claude Tag Bundle. When a change adds or removes one, the matching `github_access_changes` item in the Activity Feed event `ccr_agent_proxy_profile_updated` lists no repositories that gained or lost write access. The fields to read are `previous_access_mode` and `access_mode`, where the value `all` means `owner/*`.

```python
# item: one entry of github_access_changes
was_all = item.get("previous_access_mode") == "all"
is_all = item.get("access_mode") == "all"
if was_all and not is_all:
    print("owner/* removed")
```

The reverse test in this Python check catches an added entry. The Claude Tag API is a beta limited to Claude Enterprise organizations.